**Q: Hardly any MCP server changes its tools per session. Surely opt-in sessions would have let my orchestrator cache tool lists for all the others?**

They wouldn't have, according to SEP-2567 (created 2026-03-11), the proposal that removes sessions from the Model Context Protocol. A client can cache `tools/list` across session boundaries only if it knows that the server does not opt into session-scoped mutation, meaning results that change within a session. The client cannot know that in advance, so it re-fetches the list per session per server, even though few servers opt in. For an orchestrator that runs many subagents, the cost is `O(subagents × servers)`. That cost comes from sessions being possible, not from sessions being used, which is why making them optional would not remove it.